A woman who runs a small pottery studio has a spring class to announce. She wants a short video, a multi-image post for her followers, a paid ad and a printable handout, and she would like some of the posts to go out later in the month without her having to remember each date.

Orshot, a plugin listed in the Claude marketplace, covers this kind of job. According to its listing, the plugin makes five types of material from Orshot templates: videos, social posts, carousels, ads and PDFs. It then posts them and schedules them. Her list matches those formats: the clip is a video, the multi-image post is a carousel, the ad is an ad, and the handout is a PDF.

Each piece starts from an Orshot template. The plugin works with the Orshot connector, so she adds that connector and signs in before the plugin's skills design, render and post.